The account email check in Claude Code was improved in version 2.1.334. It now also refuses the user's git email as a client's identity. It also runs when Claude Code is used with an API key, with Bedrock or with Google Cloud's Agent Platform. According to the changelog, the way to stop the check is to disable the Privacy plugin.